**Q: Which product values can I use when filtering or grouping plugin usage? I'd like every Claude surface broken out.**

Only three surfaces have plugin attribution, so those are the only values. On the Claude API's beta `GET /v1/organizations/analytics/plugins` endpoint, the `product` dimension takes `claude_code` (Claude Code), `cowork` (Cowork) or `chat_cowork_unified` (Chat and Cowork unified, meaning Cowork's features inside claude.ai chat). The same three apply in `filter[]` and in `group_by[]`.

```
GET /v1/organizations/analytics/plugins?date=2026-03-02&filter[]=product:chat_cowork_unified
```

One condition applies to that example: `chat_cowork_unified` is accepted as a `product` filter value only where Chat and Cowork unified is available.